A theatre's stage manager is waiting on lighting cue sheets from an agent, and the developer, sitting at a terminal backstage, wants to see what the session produced without writing a script.

The `ant` CLI can list the files of a Claude Managed Agents (beta) session in one command:

```
ant beta:files list --scope-id <session_id> --beta managed-agents-2026-04-01
```

`--scope-id` takes the session ID exactly as returned at session creation, a value such as `sesn_011CZx...`, because the API validates the prefix. `--beta` supplies the `managed-agents-2026-04-01` header that session filtering requires.

The result covers files the agent wrote to `/mnt/session/outputs/` and also the input files mounted into the session. If the session went idle a moment ago, indexing takes about 1-3 seconds, so run the command again when outputs are missing. Self-hosted sandboxes have no such outputs directory.